The path `/v1/compliance/apps/projects/{project_id}` in the Claude Compliance API addresses one specific project and serves two operations. With GET, it is Get project details, which returns detailed information about the project as a `ProjectRetrieveResponse` object. With DELETE, it is Delete project, which deletes the project for compliance purposes.

```
GET /v1/compliance/apps/projects/{project_id}
DELETE /v1/compliance/apps/projects/{project_id}
```